Fallback on Claude Platform means retrying a refused request on another model, and that retry is a separate charge. It is priced at the rates of the model that handles the retry, not the model that declined. The retry's cost is added to any charge for the refusal itself. If Claude Opus 5.5 declines and Claude Opus 4.8 answers, the retry's input is billed at Claude Opus 4.8's $5 per million tokens and its output at $25 per million. The same rule applies on every platform.